**Q: Claude suddenly stopped working for our whole company, and we're on self-serve Enterprise. Someone said we're "out of credits," but I barely use it. How can that be?**

On a self-serve Claude Enterprise plan, usage is prepaid in credits, and those credits sit in one pool shared by the entire organization. The balance draws down as anyone on the team uses Claude or Claude Code, so it can run out even if your own use is light. Once the credits are gone, usage stops until more are purchased. An Owner, a Primary Owner, or someone in a custom role with the Billing permission set to "Can manage" can buy them. Plans purchased through AWS Marketplace are an exception: they're billed monthly in arrears, without upfront credits.